`skills.update` is the IAM permission for changing a skill's versions on Claude Models on Google Cloud (Anthropic managed). It authorizes creating a version with `POST /v1/skills/{skill_id}/versions` and deleting one with `DELETE /v1/skills/{skill_id}/versions/{version}`. Neither `skills.create` nor `skills.delete` covers those routes: the former applies only to `POST /v1/skills`, the latter only to `DELETE /v1/skills/{skill_id}`. The predefined Admin (`roles/claude.admin`) and User (`roles/claude.user`) roles hold all three permissions.